**When the TestDino project is unclear**

A user may begin asking about automated test runs without saying which TestDino project is meant. If the project is still ambiguous at the start of a session, or the `projectId` value is unknown, the instruction to Claude is to call TestDino's `health` tool. That call is step one of the preferred flow, ahead of `list_testruns`. The rule comes from `testdino-runs`, the run-inspection skill in the TestDino plugin in the GitHub repository anthropics/claude-plugins-community.